**When a report asks for too much at once**

Adding a 21st cost code to a project tag filter turns a working request into a `400`, since the Usage and Cost Analytics API counts all tag values in the filter and rejects more than 20 in total. Sending fewer values per request solves it. A request that breaks a limit on grouping gets the same status, and its message tells you which limit to adjust the request to. These are the two request-size causes of `400` errors in beta reports by project or project tag.